**Is there a way to work with my Realize ad campaigns from Claude just by typing what I want?**

Yes. The Realize Plugin, listed in the Claude plugin marketplace on claude.com, is built for that. It lets you query Realize campaigns, pull performance reports, and create or update campaigns, ad items and conversion rules through natural language. The plugin is powered by the Realize remote MCP, which it uses to reach Realize. It covers both reading and writing: you can ask for a campaign's performance report, and you can also ask it to create a new campaign or change an existing ad item or conversion rule.